**How to create related Salesforce records with a Composite request**

These steps use the fields and limits given in the REST API reference of the salesforce-api skill, from the salesforce plugin in Anthropic's claude-tag-plugins repository. A Composite request sends several subrequests in one call, and a later one can use an earlier result through `@{RefId.fieldPath}`.

1. Choose the `Account` values. Common fields are `Name`, `Industry`, `Type`, `AnnualRevenue`, `NumberOfEmployees`, `BillingCity/State/Country`, `Website`, `Phone`, `OwnerId` and `ParentId`.
2. Choose the `Contact` values from `FirstName`, `LastName`, `Email`, `Phone`, `Title`, `OwnerId` and `MailingCity/State/Country`, and set `AccountId` from the first result.
3. Send both to `POST /composite`:

```json
{"allOrNone": true, "compositeRequest": [
  {"method": "POST", "url": "/services/data/v66.0/sobjects/Account",
   "referenceId": "NewAccount", "body": {"Name": "Acme"}},
  {"method": "POST", "url": "/services/data/v66.0/sobjects/Contact",
   "referenceId": "NewContact",
   "body": {"LastName": "Rivera", "AccountId": "@{NewAccount.id}"}}
]}
```

4. Extend the pattern to a deal if needed. `Opportunity` also has `AccountId`, alongside `Name`, `Amount`, `StageName`, `CloseDate`, `Probability`, `Type`, `LeadSource`, `OwnerId`, `IsClosed`, `IsWon` and `ForecastCategory`. Each `OpportunityLineItem` carries `OpportunityId`, `Product2Id`, `PricebookEntryId`, `Quantity`, `UnitPrice` and `TotalPrice`.
5. Count the subrequests. The ceiling is 25 per Composite request, and only 5 of them may be query or sObject-collections subrequests. A Composite Collections call handles 200 records at most.
6. Watch parallel calls. Salesforce allows at most 25 concurrent long-running requests, meaning those that take 20 seconds or longer.